A skill marked with a team indicator in your Claude Skills list, on a Team or Enterprise plan, was put there for all users by an organization owner. You can switch it on or off as you prefer. This owner action is called provisioning. Alongside such skills, members can upload personal skills and turn on example skills, provided that skills have been enabled at the organization level.